# Decision guide: `policy-only` entry or `orgPluginSettings`?

Claude Desktop on 3P offers two places to set permissions for an MCP server that comes from a plugin. One is the `orgPluginSettings` key. The other is an entry in `managedMcpServers` whose `transport` is `policy-only`, shown in the in-app configuration window as **Tool permissions only (plugin server)**. Such an entry opens no connection; it exists to give a plugin server a tool policy through `toolPolicy`.

**Do you know the exact server name?** The entry's `name` must be spelled as the plugin declares it. If no plugin server matches, the entry has no effect.

**Have you written a `toolPolicy`?** A `policy-only` entry outranks `orgPluginSettings` for its server. An entry without `toolPolicy` therefore leaves the server unrestricted, whatever `orgPluginSettings` says about it.

**Is the goal to remove approval prompts?** When Claude Code runs the plugin server, `allow` in `toolPolicy` removes the prompt only in the Claude tab, and only in Manual mode. The remaining limits on `allow` match those listed for `permission` in `orgPluginSettings`.

**Are all devices up to date?** An older version discards the entry and falls back to `orgPluginSettings`. In a mixed fleet the choice is both: add the `policy-only` entry and keep identical permissions in `orgPluginSettings`. During that period, also avoid deploying a `managedMcpServers` list that contains nothing but `policy-only` entries.

| Situation | Applied to the plugin server |
| - | - |
| Current version, name matches, `toolPolicy` set | The entry's `toolPolicy` |
| Current version, name matches, no `toolPolicy` | No restrictions |
| Name matches no plugin server | The entry does nothing |
| Older version | `orgPluginSettings` |